**Q: Our org restricts network egress. Do I have to put our OpenTelemetry collector in Additional allowed domains before Cowork monitoring can send it anything?**

No. You can leave the collector out of the **Additional allowed domains** field in **Organization settings > Capabilities**. When sessions run in the Cowork VM and your organization limits network egress, Cowork takes care of it by adding the collector's hostname to that session's allowlist. What you still have to ensure is basic reachability: by default Cowork runs the OpenTelemetry exporter on the user's device and uses that device's network connection, so the collector must be reachable from there. Cowork monitoring is a Team and Enterprise plan feature.